**All `BetaContentBlock.TryPick*` variants (Anthropic C# SDK, beta)**

`BetaContentBlock` is the union type for blocks in a beta Claude API response, and it has one `TryPick*` method for each of its 18 variants. The variants are `Text`, `Thinking`, `RedactedThinking`, `ToolUse`, `ServerToolUse`, `WebSearchToolResult`, `WebFetchToolResult`, `AdvisorToolResult`, `CodeExecutionToolResult`, `BashCodeExecutionToolResult`, `TextEditorCodeExecutionToolResult`, `ToolSearchToolResult`, `McpToolUse`, `McpToolResult`, `McpToolListing`, `ContainerUpload`, `Compaction` and `Fallback`. Each method name is `TryPick` followed by the variant name.

```csharp
if (block.TryPickToolUse(out BetaToolUseBlock? tu)) { /* ToolUse variant */ }
```